The system card for Claude Sonnet 5.5 is where Anthropic reports its safety evaluations of that model. It is hosted on anthropic.com rather than on platform.claude.com, and its full address is https://www.anthropic.com/document/claude-sonnet-5-5-system-card. The document is specific to Claude Sonnet 5.5, the model released on September 28, 2026 and called on the Claude API with the ID `claude-sonnet-5-5`.